**What must a Java tool lambda return?**

*Newbie here, Claude Java SDK. My tool builds a `String`. Is `input -> myString` enough for `BetaRunnableTool`?*

It needs a wrapper. In the tool runner (beta), the function of a `BetaRunnableTool` returns a `BetaToolResultBlockParam.Content`, and `BetaToolResultBlockParam.Content.ofString()` converts your text into one. On the way in, the function's argument is already parsed: it is an instance of the input class, so you read its public fields directly.

```java
@JsonClassDescription("Greet a person by name")
static class GreetPerson {
    @JsonPropertyDescription("The person's name")
    public String name;
}

BetaRunnableTool greet = BetaRunnableTool.of(
    GreetPerson.class,
    input -> BetaToolResultBlockParam.Content.ofString("Hello, " + input.name));
```

For structured results such as a JSON object or a number, encode the value as a string first.